Anthropic's data lifecycle controls do not cover session content after it reaches your worker in a self-hosted Claude Managed Agents (beta) environment. The worker is the process you run to serve sessions, and conversation content and tool outputs pass through it. Anthropic therefore cannot enforce data retention in your environment. Retaining, redacting or deleting that data is your responsibility.